**Decision Guide: Delegating Admin Permissions in Claude Enterprise**

Admin permissions let an Enterprise organization hand out specific administrative access, such as billing or user management, through custom roles. Four questions settle how to do it.

**Is the person on a built-in role?** Admin permissions can't be attached to User, Admin, Owner or Primary Owner; those members keep what their role grants. To delegate specific permissions, change the member to a custom role and add them to a group assigned to a role that holds those permissions. The change removes the access of their former built-in role, so the custom role must cover whatever they still need.

**Do they need more than one area?** Either build a single role that covers all the areas, or put the member in several groups whose roles cover them together. Permissions combine additively, so both routes work. The same rule means that adding a narrower role never removes something another role grants.

**Do they need to edit roles and groups?** That requires Identity & Access set to Manage. It is the one permission with which a custom-role member can give themselves more access, because it allows changing role definitions, including their own. Keep it for trusted security and IT administrators. Someone who only handles billing shouldn't receive it.

**What will they see afterward?** Organization settings shows the member only the sections that their permissions cover. Sections outside those permissions are hidden entirely, so a delegate who reports a missing section lacks the permission for it.